**Q: I have more than one financial data integration available in Claude. Do I need to say which one it should use, or can I leave that out?**

Say which one. In financial analysis prompts to Claude, name the specific data source, such as Daloopa or Kensho/S&P Global. The integrations provide different types of data: Daloopa focuses on SEC filings and fundamentals, while Kensho offers S&P Global market data and business relationships. A few words at the start of the prompt are enough, as in "Using Daloopa, retrieve Microsoft's (MSFT) revenue, operating margin, and free cash flow for Q1 2023 through Q4 2024."